A warning that an environment is gone, or is restricted to certain members, calls for picking a different environment or selecting **Inherit** on the Claude Tag rule page that shows it. To reach that page, read the name on the line below **Environment** on the Slack channel's page, then find the same name through the **Channels** tab. Skip these steps for Slack Connect channels and for channels with channel-only access, since neither type uses an environment set by a channel rule.